A commercial counsel is negotiating data terms with a customer abroad who has rejected both her standard position and her backup position. She hopes the review will settle whether to concede and will also produce the formal assessment of the overseas transfer.

The dpa-review skill in Anthropic's claude-for-legal repository (privacy-legal plugin) does neither. When reviewing a Data Processing Agreement (DPA), it does not perform the Transfer Impact Assessment itself; it flags when one is needed.

It also does not decide whether to accept terms outside the fallbacks, the acceptable positions recorded in the team's config CLAUDE.md. Such terms are routed per the escalation table. The memo's "If they won't move" section lists the fallback for each issue, or the escalation routing if no fallback exists.